**`status.healthy` and `status.last_checked_at`**

These two fields appear in the Claude Admin API response to `GET /v1/organizations/external_storage/{external_storage_id}`, a request that needs the `anthropic-beta: efs-2026-10-01` header. They describe a customer-owned storage bucket as Anthropic's daily check last saw it. `status.healthy` says whether the bucket passed the latest check that reached a result, and `status.last_checked_at` says when that check ran. The response isn't a live test of the bucket.